**`/plugin` screens in Claude Code 2.1.143 to 2.1.145**

The `/plugin` command in Claude Code gained more information about plugins over three consecutive releases. Version 2.1.143 added projected context cost to the marketplace browse pane, given as per-turn and per-invocation token estimates. Version 2.1.144 made the browse and discover panes show when a plugin was last updated. Version 2.1.145 made the Discover and Browse screens list a plugin's commands, agents, skills, hooks and MCP/LSP servers before installation.